During live shopping streams, viewers fire off questions about sizes, bundles, and shipping faster than a host can read them. The developer needs answers within moments, thousands of times per show, on a thin budget, and the questions often require working through overlapping discount rules.

Those needs line up with how Anthropic presented Claude Haiku 4.5 at its launch on October 15, 2025. It was described as the fastest and most intelligent Haiku model so far, with near-frontier performance. The launch named three kinds of work as ideal for it, and the stream assistant has all three:

- real-time applications
- high-volume processing
- cost-sensitive deployments requiring strong reasoning

That description reflects the lineup on the launch date. The Models overview page is the place to compare Claude Haiku 4.5 with other models before choosing.